Aisha is the only tester for a product that ships as a website, a phone app and an Electron desktop app. She has older end-to-end tests to bring over, new ones to write and several failures to track down.

The E2e plugin in the Claude plugin marketplace includes an item named e2e, in lowercase, that covers this range. Its listing says that it writes, migrates, runs and debugs end-to-end tests for web, mobile, desktop and Electron, so all three of her targets are named. The tests are built with the e2e tool, which the plugin installs as e2e@0.26.1.

Those tests mix two kinds of steps: agent.act goals and locator assertions. The item also drives apps live over e2e mcp, and the plugin starts e2e's MCP server. To begin, Aisha uses "Add to Claude" at claude.com/marketplace/plugins/e2e. The listing says the plugin asks before writing tests or reports.